# How deep delegation could go in Claude Code 2.1.172

Five levels was the maximum depth that Claude Code set on June 10, 2026 for agents launching further agents. From that release, version 2.1.172, an agent that had itself been spawned could hand work to agents it launched, and those could do the same within the 5-level limit. The change let sub-agents spawn their own sub-agents.